PipelinePro is a recruiting ATS (applicant tracking system) and client-intelligence platform built by Shane, a non-technical founder, using Anything, a startup whose Claude-powered agent builds software without the user writing code. The product includes Zoho Recruit sync, candidate scoring, AI interview bots and a client portal. At the time of Anthropic's case study on Anything, Shane was already demoing PipelinePro and selling it to customers.